**The project's chat after a thread's report**

The project's chat in a Cowork project can carry work forward once a thread has reported: Claude starts the next thread or writes to one that is already there. It doesn't ask you first, unless your organization has turned off Auto mode. Each thread asks you about its own steps as its permission mode says. This applies where the organization deploys Claude Desktop with its own model provider and has turned on the project coordinator.